The CA replacement deadline for a Claude Enterprise MCP tunnel depends on what you supplied when you deployed. In general, the move to a new certificate authority (CA) must be finished before the current CA's expiry date. An install that runs on your own CA and its key (`caSecret` in Helm values, `--ca-dir` on the Docker Compose `setup` service) has an earlier cutoff: the work must be complete more than 90 days before expiry. Both dates apply to finishing the replacement, not to starting it.